Suppose a git hook inside a self-hosted Claude Code session needs to know which Slack thread a Claude Tag session belongs to. It can find out from its environment, and so can shell commands and Claude Code hooks that the session runs, along with the runner's wrapper script and `command` hook. Code in the `spawn-runner` hook cannot, because the values aren't passed there. The thread link, thread timestamp, and channel ID come through the `CLAUDE_CODE_REMOTE_SLACK_*` variables, any of which may be unset. Self-hosted environments are available in public beta to Team and Enterprise plans.